**Giving a Claude Code plugin a place in a catalog**

You have a plugin directory, say `my-first-plugin`, and want it to sit inside something that Claude Code can register and install from. Two folders come first: one for the catalog file `marketplace.json` and one for plugin copies. In your shell, at the location where the new directory belongs, create them and copy the plugin over:

```bash
mkdir -p my-marketplace/.claude-plugin my-marketplace/plugins
cp -r my-first-plugin my-marketplace/plugins/
```

The result, `my-marketplace/` with `.claude-plugin/` and `plugins/` inside, is the skeleton of a local plugin marketplace.